**I set `packages` on a Managed Agents environment with limited networking and put the package registry's host in `allowed_hosts`. That should cover it, right? I'm still getting a 400.**

Allowlisting the registry does not satisfy the requirement. In Claude Managed Agents, an environment with `limited` (deny-by-default) networking can use `packages` only when `allow_package_managers` is `true`. Without that flag the request fails with a 400, whether or not the registry appears in `allowed_hosts`.

The flag defaults to `false`, so add it explicitly:

```json
{
  "networking": {
    "type": "limited",
    "allow_package_managers": true
  }
}
```

Setting it permits package registries such as PyPI and npm and meets the condition that `packages` imposes.